Zoho Analytics Cloud is a listing in the Claude marketplace, found at claude.com/marketplace/plugins/zohoanalytics. The listing presents the Zoho Analytics MCP Server, which it describes as letting AI assistants query and analyze business data using natural language. It also calls the offering the Zoho Analytics MCP connector, and the page carries an "Add to Claude" link.